A ferry operator's developer has finished writing the pieces of a Claude support prompt in Python and plans to glue all of them together, persona included. Anthropic's customer support agent guide, built around Acme Insurance and Claude Opus 5.6, joins exactly five constants with a single space:

```python
TASK_SPECIFIC_INSTRUCTIONS = " ".join(
    [
        STATIC_GREETINGS_AND_GENERAL,
        STATIC_CAR_INSURANCE,
        STATIC_ELECTRIC_CAR_INSURANCE,
        EXAMPLES,
        ADDITIONAL_GUARDRAILS,
    ]
)
```

Three of them hold company and product facts, one holds sample chats, and one holds rules. The persona text, a string named `IDENTITY` that begins "You are Eva", stays out of the list because it is the system prompt. Anthropic advises placing most prompt content in the first `User` turn, with role prompting as the only exception. The ferry developer therefore joins timetables, fares, samples and rules, and keeps the persona separate.